Every afternoon Priya reminds Claude to run the team's style checker after changing files, and she is tired of typing the same request. The script already sits in the repository at `.claude/hooks/check-style.sh`.

A Claude Code hook runs it without a reminder. Hooks execute automatically at lifecycle events; `PostToolUse` fires after a tool call, and the matcher `Write|Edit` narrows it to the Write and Edit tools. She adds this to her settings:

```json
{
  "hooks": {
    "PostToolUse": [
      {
        "matcher": "Write|Edit",
        "hooks": [
          {
            "type": "command",
            "command": "${CLAUDE_PROJECT_DIR}/.claude/hooks/check-style.sh",
            "args": []
          }
        ]
      }
    ]
  }
}
```

The `${CLAUDE_PROJECT_DIR}` placeholder is the directory the session started in, so the script is found regardless of the working directory when the hook runs.